**Q: `Environment variable <name> contains null bytes` in Claude Code. Fix?**

There are two steps, in order. Remove the null bytes (the `\0` character) from the value of the variable that the message names, and then restart Claude Code. The restart is part of the fix, so don't skip it after cleaning up the value. Make sure you have matched the right message, because Claude Code has other null-byte errors with similar wording, such as `Path contains null bytes` and `CLAUDE_ENV_FILE (<path>) contains null bytes`. The clean-and-restart procedure is the one for the message that begins with `Environment variable`.